**I do single-cell work all day. What does Anthropic's bio-research plugin offer for it, and how does it filter during QC?**

Two of the plugin's five analysis skills target single-cell data. The Single-Cell RNA QC skill performs quality control for scRNA-seq (single-cell RNA sequencing) data, and it uses MAD-based filtering. The scvi-tools skill provides deep learning for single-cell omics, and its listing names scVI, scANVI, totalVI and PeakVI among others. Both appear in the table of skills that the plugin's `start` skill has Claude present when orienting a researcher. The same `start` skill suggests "Run QC on my single-cell data" as a request for analyzing sequencing data.